# Worked example: attaching a repository, a file and a memory store to a deployment

This request creates a Claude Managed Agents deployment (beta) whose sessions each receive three resources. The token, repository URL, file ID and memory store ID are placeholders.

```bash
curl https://api.anthropic.com/v1/deployments \
    -H 'Content-Type: application/json' \
    -H 'anthropic-version: 2026-10-21' \
    -H 'anthropic-beta: managed-agents-2026-04-01' \
    -H "Authorization: Bearer $ANTHROPIC_API_KEY" \
    -d '{
          "agent": "agent_011CZkYpogX7uDKUyvBTophP",
          "environment_id": "env_011CZkZ9X2dpNyB7HsEFoRfW",
          "name": "Daily order report",
          "initial_events": [
            {
              "type": "user.message",
              "content": [{"type": "text", "text": "Compile the order report."}]
            }
          ],
          "resources": [
            {
              "type": "github_repository",
              "url": "https://github.com/example-org/reports",
              "authorization_token": "YOUR_GITHUB_TOKEN",
              "checkout": {"type": "branch", "name": "main"}
            },
            {"type": "file", "file_id": "YOUR_FILE_ID"},
            {
              "type": "memory_store",
              "memory_store_id": "memstore_example",
              "access": "read_only",
              "instructions": "Check this store for report formatting conventions."
            }
          ]
        }'
```

**Repository.** No `mount_path` is given, so the default `/workspace/<repo-name>` applies, which here is `/workspace/reports`. The optional `checkout` selects the `main` branch.

**File.** The `file_id` refers to a previously uploaded file. Its default location is `/mnt/session/uploads/<file_id>`. Adding `mount_path` to either the file or the repository overrides the default.

**Memory store.** The store named by `memory_store_id` has to belong to the caller's organization and workspace. Because `access` is `read_only`, it is mounted as a read-only filesystem. Leaving `access` out would give `read_write`. The `instructions` text is guidance for this particular attachment. It is rendered into the memory section of the system prompt and can be up to 4096 characters long.

**Response.** The returned deployment object has a `resources` array that echoes these three entries without write-only credentials. The `github_repository` entry comes back with its `url` and `checkout`, but the authorization token is write-only and is never returned.